A podcast network generates show notes with Claude Managed Agents, and a producer keeps a browser tab open and refreshes it to see whether anything has happened. The developer would rather have the network's server notified, but wonders how that server can tell a real notification from a forged request to its public URL.

Webhooks in Claude Managed Agents answer both parts. First, the developer registers an endpoint, the URL on the network's server that receives deliveries. Second, the handler verifies the HMAC signature (a keyed hash used to authenticate a message) before acting on what arrives, and discards requests that fail verification.

The supported event types and the delivery semantics determine what the handler can expect. Both appear, along with endpoint registration and HMAC signature verification, in the Webhooks documentation under `https://platform.claude.com/docs/en/managed-agents/` on platform.claude.com.